After a tool call, when a session starts, and when a prompt is submitted are the three moments at which hooks from one Claude marketplace plugin run. In that order, the hooks are named PostToolUse, SessionStart and UserPromptSubmit. All three come with the Long Session plugin, which tells Claude to write a handoff document when the context passes a token threshold.